**Debugging a Zoom Video SDK web app**

Getting debug output from a web app built on the Zoom Video SDK is a separate call from setup, according to the example in the Zoom plugin for Claude. Setup comes first: `ZoomVideo.createClient()` makes the client, and `await client.init('en-US', 'CDN', {...})` starts it with four options switched on, namely `leaveOnPageUnload`, `patchJsMedia`, `stayAwake` and `enforceMultipleVideos`. Debug mode is then enabled on `ZoomVideo` itself through its log level:

```javascript
ZoomVideo.setLogLevel('debug');
```